**I tried `ant @completion powershell` to get tab completion for Anthropic's Claude API command-line tool. Is that the right form, and how do I keep completion after closing the window?**

Two things need to change. In PowerShell, put `@completion` in quotes, and name the shell `pwsh`. This command generates the `ant` CLI's completion script and loads it:

```powershell
ant '@completion' pwsh | Out-String | Invoke-Expression
```

To make completion persist across sessions, append the generated script to your PowerShell profile with this command:

```powershell
ant '@completion' pwsh >> $PROFILE
```